The NuGet package `Anthropic` refers to two different libraries depending on its version. From version 10 onward, it is the official Anthropic SDK for C#, used to call the Claude API. Versions 3.X and below held a community-built SDK from tryAGI. That community client now lives in a separate NuGet package called `tryAGI.Anthropic`, and a project that needs to keep using it should change its package reference to that name.